**I map every Compliance API Activity Feed entry to `actor.user_id` for a "done by" column, and lots of rows come out blank. What am I missing?**

Only one kind of actor has that field. In the Activity Feed (`GET /v1/compliance/activities`), `actor` is a discriminated union, meaning its `type` value decides which other keys are present. Read `actor.type` first, then pick the identifier that belongs to it. The documented values are `user_actor`, `api_actor`, `admin_api_key_actor`, `unauthenticated_user_actor`, `anthropic_actor`, `system_actor`, and `scim_directory_sync_actor`. `user_id` is a key field of `user_actor`, while `api_actor`, for example, carries `api_key_id`.

Leave room for values outside that list. When your handler meets an `actor.type` or an activity `type` that it doesn't recognize, pass the entry through, and ignore any fields you didn't expect. New activity types then won't break the integration.